A solar-energy cooperative posts a fourth-quarter report for its members, and the dashboard should show a summary that points back to the document under a readable name. The PDF went through Claude Platform's Files API earlier, and `uploaded` holds the object that `client.files.upload` returned.

A Messages API call in the TypeScript SDK combines the instruction and the file in one user message. The `title` and `citations` fields belong on the document block itself, as siblings of `source`:

```typescript
const response = await client.messages.create({
  model: "claude-opus-5-6",
  max_tokens: 16000,
  messages: [
    {
      role: "user",
      content: [
        { type: "text", text: "Summarize the key findings in this report." },
        {
          type: "document",
          source: { type: "file", file_id: uploaded.id },
          title: "Q4 Report",
          citations: { enabled: true },
        },
      ],
    },
  ],
});
```

No beta header is needed with SDK 0.119.0 or later. The report's content is billed as input tokens when this request uses it.